**Q: I believe both search tools in the Managed Agents toolset start from the working directory unless they're pointed somewhere else. True?**

True. The `glob` tool, which returns paths matching a pattern, and the `grep` tool, which returns lines matching a regular expression, both accept an optional `path` string in the `agent_toolset_20260401` toolset of Anthropic's beta Managed Agents API. It gives the directory root to search under, and it defaults to the runner's working directory.

To search under a different directory, add `path` next to `pattern`. The first input here is for `glob` and the second is for `grep`:

```json
{"pattern": "**/*.go", "path": "src"}
```

```json
{"pattern": "TODO", "path": "src"}
```